**A platform for project management, issue tracking and Git/SVN**

Project management, issue tracking and Git/SVN version control are the three areas covered by one platform that Claude can be connected to through a marketplace plugin. According to that plugin's listing in the Claude marketplace, teams worldwide use the platform. The plugin is called Backlog MCP Server, and the platform it describes is Backlog, made by Nulab.